Chats that never enter a user's history, memory, or search are possible in Claude Desktop on 3P, but only after an administrator opts in. Such incognito chats send nothing to the organization's telemetry collector, and one held on the user's computer leaves the organization without a record. They are not hidden from the model provider, which receives whatever any chat sends. Opting in means setting the boolean key `incognitoChatsEnabled` ("Allow incognito chats", since 20.10192.0) to `true`.